Saying "change nothing" keeps a Claude API project's files as they are, and so does asking a question, asking for links or giving the subcommand alone: the user gets a description of the diff and an offer to apply it. Saying "find what you can" or "make it faster", or naming an idea to try, already counts as a yes to uncommitted working-tree edits. Committing and spending are separate matters, each with its own approval. That is how the claude-api skill's `/claude-api latency-optimize` interprets requests.